The RSVPify connector for Claude covers six kinds of event work: building event websites, creating registration forms, managing guests, seating guests, sending campaigns and generating reports. According to its Claude marketplace listing, a user can do all of these without leaving the conversation with Claude. RSVPify is the event operations platform in which that work takes place.